**Is token counting more lenient on body size than sending a message? And what about batches and file uploads on the Claude API?**

Token counting is no more lenient: on the first-party Claude API, the Token Counting API and the Messages API share the same 128 MB maximum. The other two endpoint types allow more:

| Endpoint type | Maximum request size |
| --- | --- |
| Messages API | 128 MB |
| Token Counting API | 128 MB |
| Batch API | 256 MB |
| Files API | 500 MB |

A 200 MB request, for instance, is too big for Messages but within the Batch API's limit. These figures apply to the first-party API only. If you reach Claude through another platform, check the API overview for that platform's limits rather than assuming these numbers.